# How to Create a Weekly Zoom Series with a Retry Wrapper

These steps follow the meeting lifecycle example in the `rest-api` skill of the Zoom plugin (`partner-built/zoom-plugin` in Anthropic's `knowledge-work-plugins` repository).

**1. Describe the series.** A recurring meeting with a fixed time takes meeting `type: 8`, a `start_time`, a `duration` and a `recurrence` object that holds the repeat schedule.

```javascript
const recurringMeeting = {
  topic: 'Weekly Team Sync',
  type: 8,  // Recurring with fixed time
  start_time: '2025-03-15T10:00:00Z',
  duration: 30,
  recurrence: {
    type: 2,  // Weekly
    repeat_interval: 1,
    weekly_days: '1,3,5',
    end_times: 20  // 20 occurrences
  }
};
```

**2. Check the `recurrence` fields.** The inner `type: 2` means weekly and is separate from the outer meeting type. The sample sets `repeat_interval: 1`, writes `weekly_days` as a comma-separated string of day numbers, and uses `end_times` for the number of occurrences, here 20.

**3. Account for the daily cap.** According to the example, meeting and webinar create/update operations are limited to 100 per day per user, with a reset at 00:00 UTC.

**4. Send the request through the retry function.** It wraps `createMeeting(accessToken, meetingData)`, the example's helper that POSTs the object to `https://api.zoom.us/v2/users/me/meetings` and throws an error when the response fails.

```javascript
async function createMeetingWithRetry(accessToken, meetingData, maxRetries = 3) {
  for (let attempt = 1; attempt <= maxRetries; attempt++) {
    try {
      return await createMeeting(accessToken, meetingData);
    } catch (error) {
      if (error.message.includes('Too many requests')) {
        console.log(`Hit per-user limit. Attempt ${attempt}/${maxRetries}`);
        if (attempt < maxRetries) {
          await sleep(5000);  // Wait 5 seconds
          continue;
        }
      }
      throw error;
    }
  }
}

const meeting = await createMeetingWithRetry(accessToken, recurringMeeting);
```

A message containing `Too many requests` leads to a 5-second wait and another attempt. When the last attempt fails, the error is rethrown to the caller, and an error with any other message is rethrown at once.